**Reading an order of messages to find where effort changes**

Take the order `user` question, effort `system` message. Claude answers that question at the new level, because the message comes directly after a `user` turn with new input. Now take `user` question, `assistant` reply, effort `system` message. Here the level is held until the next `user` turn with new input arrives, and that holds for any spot other than the first. Turns with only `tool_result` blocks aren't new input. This position rule is part of per-message effort, a Claude API beta.